Two environment variables, `ANTHROPIC_API_KEY` and `ANTHROPIC_AUTH_TOKEN`, are missing from the environment of any shell command that `claude-opus-5-6` requests in Anthropic's Python orchestration mode example for the Claude API. They are removed before bash starts, and `~/.bashrc` is skipped because it could put them back. The command is otherwise unconfined, running without a sandbox and with the launcher's permissions. The mechanism is the argument list that `run_bash` builds from `without_keys` and `--norc`:

```python
without_keys = ["env", "-u", "ANTHROPIC_API_KEY", "-u", "ANTHROPIC_AUTH_TOKEN"]
proc = subprocess.run(
    [*without_keys, "bash", "--norc", "-c", command],
    cwd=WORK_DIR,
    capture_output=True,
    text=True,
    errors="replace",
    timeout=BASH_TIMEOUT_SECONDS,
)
```